Another company should be assumed able to reach whatever Claude Tag holds in a Slack Connect channel you share with it: the instructions, the notes, the connectors and the repositories. Two moments call for a review, namely before enabling Claude in an already shared channel and before sharing a channel in which Claude is already on. The review covers the channel's memory files and its bundles, which supply connectors and repositories; take the channel out of each bundle that shouldn't be used there. Bundles are checked from the channel's page under **Claude's access > Channels**.